**A channel rule that casual requests shouldn't override**

In a busy recruiting channel, teammates keep asking Claude to remember conflicting preferences about how to lay out interview schedules. The team lead wants one settled rule that wins over whatever was remembered last.

In Claude Tag (Claude in Slack), standing rules for a single channel go in the **Channel instructions** field on the **Configure** page. They outrank channel memory, which is what Claude keeps when someone asks it to remember something, and they reach that channel only.

The lead opens the page from the **Configure** link in the footer of any Claude reply in the channel, or sends `@Claude !configure` for a link. The page is on claude.ai and requires being signed in to the Claude organization. Channel members can edit the field unless an admin has restricted editing. Once saved, the change applies to new sessions started in the channel.